Only candidates that a clean agent confirms reach the report and the counts; whatever it refutes or leaves unresolved is recorded apart from them. When a reachability gate's claim fails, Claude drops or reworks the gate, gives the failed patch a `refuted-` name, and lists it in the report as not to be applied. Any rework becomes a new patch file, validated by a fresh clean agent. An unsettled gate is still delivered, under an `unresolved-` name, but no count includes it. These outcomes are defined by Default Attack Surface Reduction, Stage 1 of the Claude Security plugin's attack-surface-analysis skill.